**Q: I assumed Claude Tag only validates an authorization server's allowed hosts once, when you connect it. Is that right? And can the hosts include the token endpoint's host at all?**

The check isn't one-time. When you connect an authorization server through Claude Tag's federated agent access, the connect dialog accepts allowed hosts that cover the token endpoint's host only if you also list **Allowed API paths**. That same rule is then checked again on every request. Because the dialog already enforces it, the HTTP 403 that begins "request blocked: this credential's allowed hosts include its own token endpoint" isn't expected in normal use. If a connection does cover that host with no API paths listed, all its requests are refused until an admin fixes it.